**Run the script or read it?**

Claude can use a script bundled in an Agent Skill (a directory of instructions and resources) in two ways: executing it for its result or opening it to study its logic. An author who wants the fields extracted writes "Run `analyze_form.py` to extract fields". If the goal is for Claude to consult the logic instead, the line becomes "See `analyze_form.py` for the extraction algorithm". Stating the choice this explicitly is called making execution intent clear.